Two colleagues at different software companies compare memos from the same launch review tool. The general counsel's memo carries a work-product heading, while the product manager's reads like research notes with points to raise with a lawyer. The PM asks whether something is broken.

Nothing is. In the product-legal plugin from Anthropic's anthropics/claude-for-legal repository, the cold-start interview asks who will use the plugin day to day, and that role feeds every skill's work-product header and output framing. A lawyer gets the header "ATTORNEY WORK PRODUCT." A non-lawyer gets research framing, plus attorney-review checkpoints before a launch clears. The general counsel chose "Lawyer or legal professional," and the PM chose one of the two non-lawyer options. Running `/product-legal:cold-start-interview --redo` re-interviews a user whose role was recorded wrongly.